A clause such as "service providers who assist us in operating our business" ages better than a list of every vendor, because wording that is too specific breaks when routine changes happen, while wording still has to be specific enough to mean something. New text should also sound like the rest of the policy, so the actual policy document is read before drafting rather than only the config CLAUDE.md summary. Both rules are among the suggested-language quality standards of the policy-monitor skill in the privacy-legal plugin, anthropics/claude-for-legal.